**Signing in with a company identity**

Farid has just joined a large manufacturer as a firmware developer. He signs in to every internal tool with his work credentials, and he has heard that the company routes Claude through a server that it hosts itself. He wonders whether he must find that server's address before he can use Claude Code.

He does not. When an organization runs a self-hosted Claude apps gateway, the admin pre-configures the gateway URL. Farid starts Claude Code and uses the login command:

```text
/login
```

It opens directly on the **Cloud gateway** screen, where he signs in with corporate SSO (single sign-on). This path applies only if the organization runs such a gateway. Otherwise, Claude Code logins use a Claude subscription, Claude Console or a supported enterprise cloud provider.